# Worked Example: Scopes for a Zoom Rooms Reorganization Tool

A developer plans a tool that rearranges Zoom Rooms locations, retags the rooms and changes the app version on devices. The endpoint-to-scope tables in `granular-scopes.md`, a reference file of the Zoom plugin for Claude, give the granular OAuth scope (the permission string listed for an endpoint) for each step. The developer chooses the `:admin` variants.

1. **Survey the locations.** "List Zoom Room locations" needs `list_locations`, and "Get Zoom Room location profile" needs the read scope on `location`.
2. **Revise the structure.** Getting and updating the location structure use the read and update scopes on `location_hierarchy`.
3. **Move a location and edit its profile.** One scope, the update scope on `location`, covers "Change the assigned parent location" as well as "Update Zoom Room location profile".
4. **Adjust settings.** The get and update settings endpoints use `location_settings`.
5. **Retag rooms.** Assigning tags, to one Zoom Room or to Zoom Rooms by location ID, uses the update scope on `room_tag`. Un-assigning tags from a room uses its delete scope.
6. **Handle devices.** The tool changes the app version and deletes a Zoom Room user device.

The resulting list:

```
zoom_rooms:read:list_locations:admin
zoom_rooms:read:location:admin
zoom_rooms:read:location_hierarchy:admin
zoom_rooms:update:location_hierarchy:admin
zoom_rooms:update:location:admin
zoom_rooms:read:location_settings:admin
zoom_rooms:update:location_settings:admin
zoom_rooms:update:room_tag:admin
zoom_rooms:delete:room_tag:admin
zoom_rooms:update:device_app_version:admin
zoom_rooms:delete:device:admin
```

The first seven scopes are also listed with `:master`, and so is the app version scope, as `zoom_rooms:update:device_app_version:master`. The two `room_tag` scopes and `zoom_rooms:delete:device:admin` appear in `:admin` form only.